**Knowing when to renew a claude.ai login in Claude Code**

Developers who sign in to Claude Code with a claude.ai account get advance notice before that sign-in runs out. Of the two end dates attached to the stored login, the earlier one triggers the notice: from that day, Claude Code displays text along the lines of `login expires in 3 days`. The fix is one command:

```text
/login
```

Sessions whose active credential is anything other than a claude.ai login never see this expiry warning.